**Five active tunnels, one suspicious Owner session. Scope and timing of the check?**

*Claude Enterprise MCP tunnels. Keep it brief, please.*

The scope is all five, since the check of certificates and tokens covers each active tunnel. As for timing, run it when a step of the response sends you to it, and only after securing any Owner's account that could be compromised. For each tunnel, the engineer lists the certificate authorities that should be there, and an Owner compares that list with **Certificates** on the tunnel's page and checks each token. Once finished, go back to the step that sent you and continue from there. A tunnel that failed the check needs no second check.